**Q: I've always typed my tool names after `--allowedTools` as separate arguments. After updating Claude Code, my script won't launch. Isn't that form still fine?**

Not always. Claude Code 2.1.333, released November 30, 2026, changed both `--allowedTools` and `--tools` to stop the launch on some lists that are given as several values. The fix is to put the whole list in one value:

```
claude --allowedTools "Read,Edit,Write"
```

Apply the same single-value form to `--tools`. The change was described as affecting some multi-value lists rather than all of them, so one of your scripts may still start while another stops. Rewriting each list as one value follows the recommended form in both cases.